Guessing request size from character counts is how a tabletop-campaign archive's rival, a sermon-drafting tool, handles half-finished drafts. Its developer avoids measuring properly for fear of spending the one key that lets the draft continue.

The fear is unfounded. The tool uses Resumable Messages, a Claude API beta (header `resumption-2026-10-08`) that continues a paused turn with a resumption token. The token counting endpoint accepts the `resumption` field, and the token stays usable afterward:

```json
"resumption": { "type": "enabled", "token": "Er0BCkYIBxgC..." }
```

The developer can count first and then send the same token in the real resuming request. The returned count includes the incomplete block, the part that was unfinished at the pause, so it covers more than the complete blocks alone. The SDK's automatic resuming doesn't apply to token counting.